**Will the tutor notice a student's question during grading?**

A coding bootcamp's tutor agent, built on Claude Managed Agents, launches a long test suite against a student's project and has nothing else to do for now. The developer wants to know whether a new question from the student sits unread until the tests finish.

With async tools it doesn't have to. In such a session the agent writes short scripts that call its tools, and it then waits until one of three things happens: a script gives output, a script ends, or a message arrives. The student's question is the third case. After any of them, the agent can respond, start more scripts, or wait again.

Async tools are in beta on select models. Send the beta header `managed-agents-2026-04-01` and set `async_tools` to `{"type": "enabled"}` at session creation.